The core of `fto-triage`, the freedom-to-operate skill in Anthropic's ip-legal plugin, is a claim-chart first pass. Claude is told to select the patents with the most plausible read on the product, usually the 2–5 with the closest technical mapping, and to write one chart per independent claim, covering every element, preamble included. The chart has this shape:

```markdown
| Claim element | Does the product practice this? | Basis |
|---|---|---|
| "A [preamble phrase]" | [yes / no / possibly / depends on construction] | [one sentence — what in the product maps; what doesn't; what's ambiguous] |
| "comprising [element 1]" | [yes / no / possibly] | [mapping or gap] |
```